**`PDFDocument.load` in pdf-lib**

`PDFDocument.load` opens an existing PDF from its bytes in pdf-lib, a JavaScript PDF library. The pdf skill reference of the research agent in Anthropic's claude-agent-sdk-demos repository reads those bytes with `fs.readFileSync`, then uses `getPageCount()` to count pages, `addPage([600, 400])` to add one, and `drawText` to write on it. `pdfDoc.save()` returns the modified bytes, which `fs.writeFileSync` puts on disk.

```javascript
import { PDFDocument } from 'pdf-lib';
import fs from 'fs';

async function manipulatePDF() {
    const existingPdfBytes = fs.readFileSync('input.pdf');
    const pdfDoc = await PDFDocument.load(existingPdfBytes);

    const pageCount = pdfDoc.getPageCount();
    console.log(`Document has ${pageCount} pages`);

    const newPage = pdfDoc.addPage([600, 400]);
    newPage.drawText('Added by pdf-lib', {
        x: 100,
        y: 300,
        size: 16
    });

    const pdfBytes = await pdfDoc.save();
    fs.writeFileSync('modified.pdf', pdfBytes);
}
```